**Are MCP tunnel routes scoped per member?** Claude Enterprise. Our database tools are meant for the data engineers, and I figured the route only works for whoever I intended it for.

Routes don't limit members that way. A route is the path along which the tunnel's proxy forwards requests to an MCP server in your network, and Claude can call it on behalf of any member of your organization. The place to narrow access is the MCP server itself. Require OAuth sign-in on the database tools server, then restrict access there so that only the data engineers are let through. The tunnel doesn't authenticate to your servers, so the decision about who may use one stays with that server.